Dmitri operates the proxy that carries his company's model traffic. It copies only the headers and body fields on a list he wrote, and developers say Claude Code reports their sessions as not eligible.

His list is probably blocking the server-side checks of Claude Code's auto mode, in which a classifier checks actions such as shell commands before they run. To let those checks through on requests, the gateway forwards both of these unchanged:

- the `anthropic-beta` header
- the `safeguards` body field

Forwarding only one isn't sufficient, because the two travel as a pair. One format differs: on the Amazon Bedrock InvokeModel format, the gateway forwards the `anthropic_beta` body field in place of the header.

Requests are half of the job. Dmitri's proxy also has to keep the `safeguard_results` field in responses so that the checks' results get through.